**What is Natoma, and how do I get it into Claude?**

Natoma is a plugin listed in the Claude marketplace, on the page at claude.com/marketplace/plugins/natoma. Its tagline there reads "Access all your internal tools, enterprise apps & data." To install it, you follow the "Add to Claude" link on that listing page, which opens in a new tab. The same page describes what Natoma is meant to do and names the tools that come with it, among them getJiraIssue, list-databases and list_users.